**Policy names that change with the bucket**

Some inline IAM policies for a customer-held Amazon S3 bucket in Enterprise Frontier Safeguards (EFS) are named after the bucket, and some are not. With the Terraform variable `bucket_name` set to `example-bucket`, the setup file names the transcripts policy `anthropic-efs-transcripts-example-bucket` and the review policy `anthropic-efs-review-example-bucket`. The media-erasure role's policy stays `anthropic-media-erasure` whatever the bucket is called, and the verify role's policy stays `anthropic-verify`.